**Q: Years ago our team wrote its own thin Go wrapper around HTTP, and it now talks to the Claude API. Must we rip it out and adopt the Anthropic SDK before Claude API spans can appear in our OpenTelemetry traces?**

The wrapper can stay. Any Go code that calls the Claude API without the Anthropic SDK, whether through raw HTTP or another client, can connect API spans to your trace by putting the active span's trace context into the request headers. Add this line where the wrapper has built the request but not yet sent it:

```go
propagation.TraceContext{}.Inject(ctx, propagation.HeaderCarrier(req.Header))
```

Here `ctx` is the context that holds your active span, and `req` is the outgoing request. Both `TraceContext` and `HeaderCarrier` come from `go.opentelemetry.io/otel/propagation`.